**Both `examples[].results` and `variants[].metrics` can hold scores in hillclimb state v2. Which one wins?**

`examples[].results` wins whenever it has the metric. That field maps each variant id to its list of repetition results, each with a `scores` object, and the report UI derives every aggregate from it at render time. `variants[].metrics` plays a narrower part: it is a fallback, consulted only for a metric that appears in no example's `scores` at all. The rule is applied metric by metric, so one report can compute most numbers from the rows and take a single run-level number from the variant. To change an aggregate for a metric that is graded per row, change the underlying results and rebuild the report.